**A downloaded file's name came from the website**

The name on a download looks like harmless metadata, and so does the title on a tab or a line in the network log. All of them are things a webpage returns. When Claude browses through the beta browser toolset of the Python or TypeScript SDK, handle these values, along with console entries, screenshots, and the page's text, under one label: untrusted.